CLAUDE.md load order in Claude Code runs from the broadest scope to the most specific:

1. Managed policy, which holds organization-wide instructions
2. User instructions, your preferences for all projects
3. Project instructions, shared with the team
4. Local instructions, your preferences for the current project

As a result of this sequence, a project instruction appears in context after a user instruction.